An Anthropic-internal safety check, absent from customer requests, sat on each agent's tool use during the Claude Opus 5.5 elapsed-time runs and lengthened every request in every configuration. It matters on the DRACO research benchmark, where request counts differed: without the time-matters sentence and clock, the single agent made about twice as many requests and the team about a third more. The DRACO time savings probably look slightly larger as a result.